**How to install life sciences skills in Claude Code**

Anthropic's GitHub repository anthropics/life-sciences holds the Life Sciences Marketplace for Claude Code, which supplies skills for life sciences research. A skill, in the words of the repository's README, is one of a set of "domain-specific workflows that extend Claude's expertise." Getting one into Claude Code takes two steps.

**Step 1. Add the marketplace.** Run this command first:

```bash
/plugin marketplace add anthropics/life-sciences
```

**Step 2. Install the skills you want.** Each skill has a plugin ID made of its name followed by `@life-sciences`, and that ID is what you pass to `/plugin install`. The README's Quick Start gives three examples:

```bash
/plugin install clinical-trial-protocol@life-sciences
/plugin install scientific-problem-selection@life-sciences
/plugin install binder-gauntlet@life-sciences
```

The first of these lines installs Clinical Trial Protocol, the skill to use when you need an FDA/NIH-compliant clinical trial protocol. It covers protocols for medical devices as well as for drugs.

The last line installs Binder Gauntlet, which works on protein binders that were designed de novo, meaning from scratch. It does three jobs: it validates the binders using independent re-prediction and controls, it profiles their developability, and it writes a dossier that says what was not checked. Everything that Binder Gauntlet reports is a computational prediction, so read its validation, its developability profile and its dossier with that limit in mind.